The network access setting of a Claude Tag channel's environment, the sandbox where Claude works, decides a request that no domain entry (host allow or block rule) and no credential matches. Agent Proxy, Claude Tag's network layer, follows that setting as its fallback. One exception applies: once an entry names a host and allows only some methods, which is the default, or only some paths, Agent Proxy refuses unmatched requests to that host. Domain entries are managed with the beta Claude Tag API, for Claude Enterprise organizations only.